# How to check a custom skill after you upload it to Claude

A custom skill is a folder containing a `SKILL.md` file of instructions that Claude loads when a task matches the skill's description. Once yours is uploaded to claude.ai or the Claude desktop app, there are two separate things to find out: whether Claude loads it, and whether it makes Claude's answers better.

## Part 1: Does it load?

1. **Switch the skill on.** On claude.ai, open your skills at claude.ai/customize/skills/yours. In the desktop app, select **Customize** in the sidebar and then **Skills**; if the sidebar shows **Plugins** instead, select that. Turn the skill on.
2. **Send prompts that ought to trigger it.** Write the kind of request the skill was built for, then read Claude's thinking to confirm that it is loading the skill.
3. **Revise the description when it misses.** If Claude isn't using the skill when you expect it to, change the `description` and try again.

## Part 2: Does it help?

A handful of trial prompts establishes that the skill loads. It says nothing about whether the output improved. That question calls for `skill-creator`, a skill from Anthropic that helps you write and test other skills. You agree on a set of test prompts, and `skill-creator` runs your skill on them, shows you the results and helps you revise.

On claude.ai, the evaluation takes two steps:

1. Go back to claude.ai/customize/skills/yours and check that `skill-creator` is turned on.
2. Ask Claude to evaluate your skill.